A person's `tool.call` hook in Claude Code is able to answer in place of a Skill call, or to change `input.skill`, just as it may for other tools, unless `allowManagedModsOnly` closes that route. This remains so even though a skill's body is protected on its way into the conversation, because that protection covers only rewording of the row in transit. The limited protection is the hold that the sec-default mod, the security default for organizations, applies at `session.append`.